# Memo: Can Claude Cover Our Ten-Language Rollout?

**To:** Product lead, documentation search
**Re:** Language readiness

**Availability.** Claude's multilingual support is stable and works on every model. It is offered on the Claude API, Claude Platform on AWS, Amazon Bedrock, Amazon Bedrock (bedrock-runtime), Microsoft Foundry, and Claude Models on Google Cloud in its Anthropic managed and Google managed forms. Claude is notably strong on zero-shot tasks, those posed without examples, across languages.

**Evidence.** Nine of our languages have zero-shot scores on Global-MMLU, a multilingual extension of the MMLU test set. Each list below gives Claude Fable 5.2, Claude Opus 5.6, Claude Sonnet 5.6 and Claude Haiku 5.5 in that order, as a share of the model's own English score.

- Japanese: 99.5%, 99.0%, 98.7%, 97.4%
- Korean: 99.6%, 99.0%, 98.5%, 97.0%
- Simplified Chinese: 99.6%, 99.2%, 98.9%, 97.7%
- Indonesian: 99.4%, 99.2%, 98.6%, 97.1%
- German: 99.5%, 99.1%, 98.8%, 97.4%
- French: 99.6%, 99.2%, 99.0%, 97.7%
- Italian: 99.5%, 99.3%, 99.0%, 97.7%
- Spanish: 99.8%, 99.6%, 99.2%, 98.1%
- Brazilian Portuguese: 99.4%, 99.3%, 99.1%, 98.1%

These numbers should not decide which model we buy. They compare languages inside a model and do not rank the four. Differences below about 1 percentage point are noise.

**The tenth language.** Polish does not appear in Anthropic's table, which is no sign that it is unsupported. Claude reads and writes most world languages that use standard Unicode characters and is capable in many that the table omits. Performance does vary: it is particularly strong where a language is widely spoken and remains meaningful where digital resources are scarcer.

**Recommendation.** Test all ten languages on our own content before launch.